**`sshHostAllowlist` and jump hosts in Claude Desktop**

*Q: The target server is on our `sshHostAllowlist`, yet Claude Desktop refuses the Code session. We hop through a bastion. I thought only the destination counted?*

That stopped being true in v3.1623.0 (2026-10-20), a breaking change. `sshHostAllowlist`, in claude.ai admin settings and in Claude Code's managed settings, was extended to jump hosts. Each `ProxyJump` host, and the host in a `ProxyCommand` written `ssh -W %h:%p host`, must be on every list that is set, by its `HostName`.

Where claude.ai admin settings apply, also check the list in the computer's own managed settings. Hosts missing from it are refused whatever admin settings allow, and an empty or malformed list turns SSH off. With no list there, only the admin settings list applies.